Abuse of the authorization server, impersonation through `localhost` redirect URIs, and the question of which metadata documents to trust are three concerns that the 2026-07-28 version of the Model Context Protocol (MCP) authorization specification groups together. All three apply to authorization servers that implement Client ID Metadata Documents. For such a server, weighing these security implications is a MUST-level requirement, and the detailed treatment is in the OAuth Client ID Metadata Document specification, Section 6.